**Q: Our HR files are honestly scattered across a dozen folders, and I can probably dig up six documents. Is that enough for the employment-legal cold-start interview?**

The interview will accept six, with a flag. The cold-start-interview skill in claude-for-legal's employment-legal plugin asks for a mix of recent employment documents: termination memos, offer letters, severance agreements, PIPs (performance improvement plans) and accommodation requests. It treats ten as a good floor and says twenty gives a much clearer picture. For users with an HRIS (HR information system) or good document visibility, it aims for 10-20.

With poor visibility like yours, it takes whatever you can pull. Every section of the practice profile built from fewer than 10 documents is then marked:

```
[LIMITED DATA — N documents reviewed]
```